**Naming rules for Agent Skills? Candidates: `anthropic-invoices`, `invoices.v2`, `invoice-parser-2`.**

Only `invoice-parser-2` passes. An Agent Skill's name is the `name` field in the YAML frontmatter of its `SKILL.md` file, and four rules apply:

- It can be at most 64 characters long.
- It may use only lowercase letters, numbers, and hyphens.
- It cannot contain XML tags.
- It cannot contain the reserved words `anthropic` or `claude`.

Your first candidate includes a reserved word. The second has a period, which falls outside the allowed characters, as do spaces, underscores, and capital letters. The valid one looks like this in place:

```markdown
---
name: invoice-parser-2
description: Extract totals and dates from invoices. Use when the user asks to read or summarize an invoice.
---
```